**Opt-in mode for non-local `$ref`s under SEP-2106**

The opt-in fetch mode is an exception that SEP-2106, the Final Model Context Protocol (MCP) proposal created 2026-01-06, allows to its ban on automatic network dereferencing. Implementations MAY offer a mode that fetches non-local `$ref`s, meaning schema references that point outside the document. It MUST be disabled by default. It SHOULD enforce an allowlist of hosts, or at minimum reject loopback, link-local and private network addresses. It SHOULD also apply timeouts and size limits and log the URIs that it dereferences.